**Evaluation tool for prompts**

The Evaluation tool helps developers improve the prompts they write for Claude. With it they can identify edge cases where a prompt performs poorly, rate individual results, check that performance stays consistent across different inputs, and review results to spot patterns that point to improvements. Its goal is more robust and reliable AI applications. This description comes from the evaluation run in the Claude Cookbook guide on retrieval augmented generation, published July 2, 2024, where the generated answer also mentioned the tool's beta status.